**Zoom plugin: repository structure**

The Zoom plugin in `partner-built/zoom-plugin` of the GitHub repository anthropics/knowledge-work-plugins is a partner-built Claude plugin for planning, building and debugging Zoom integrations. Under the heading "Unreleased", its changelog records that the repository was aligned with the current Claude plugin structure. That structure centers on three paths:

```
.claude-plugin/plugin.json
skills/
.mcp.json
```

The first is the plugin manifest, the second holds the skills that implement the plugin's slash workflows, and the third defines the bundled Zoom MCP (Model Context Protocol) connectors.